**Glossary: terms for building hierarchical agent systems**

The definitions below follow Anthropic's guide "Building Effective AI Agents," from its chapter on common architecture patterns.

**Supervisor agent.** The central controller of a hierarchical multi-agent system, which coordinates multiple role-specific agents through task delegation.

**Subagent.** A specialist agent working under a supervisor. A subagent can in turn have its own subagents.

**Subagent team leader.** The member of a nested group of subagents that deals with the supervisor. The group is abstracted from the supervisor, which interacts only with this leader and stays unaware of any delegation further down.

**Agentic workflow.** A means of structured orchestration for multi-step processes. It defines the sequence in which agents execute tasks across distributed environments and the conditions under which they do so. The guide presents workflows as supporting both the centralized pattern, where a supervisor delegates, and the decentralized pattern, where agents collaborate peer to peer.

**Context editing.** A context management strategy that the guide recommends for hierarchical systems. When an agent nears its token limits, stale tool calls and results are cleared automatically, and the conversation flow is kept intact.

**Memory tools.** Another recommended context management strategy. These tools let agents store information outside the context window and retrieve it later, using file-based systems that persist across sessions.

Context editing and memory tools address the same challenge in different ways. The first removes stale material from the context, while the second gives agents a place outside the window to keep information from one session to the next.